**With async tools on the Messages API, what happens when Claude runs out of things to do and my slow tool still hasn't finished?**

That case is what the wait tool covers. Async tools, launched on December 9, 2026, let your application answer a slow call immediately with a `tool_result` block whose `status` is `"running"` and send the real result later. The launch introduced a wait tool alongside them. You declare it in the request's `tools`, and on a model that supports async tools, Claude calls it when it has nothing else to do or say until a result arrives.

To get the types for async tools, the release notes said to update to the latest version of the SDK. Support varies by platform and model, and on the Claude API the Models API reports it as `capabilities.async_tools.supported`.